**Configure the fallback once, on the Python client**

Individual calls need no retry logic when the Python client handles refusals itself. Here the call asks `claude-opus-5-5` for fast speed; if it's refused, `claude-opus-4-8` receives the request at standard speed because `None` removes `speed` from the retry. The serving model's name arrives in `response.model`. The class doing the work is `BetaRefusalFallbackMiddleware`.

```python
from anthropic import Anthropic, BetaRefusalFallbackMiddleware

fallback = BetaRefusalFallbackMiddleware([{"model": "claude-opus-4-8", "speed": None}])
client = Anthropic(middleware=[fallback])

response = client.beta.messages.create(
    model="claude-opus-5-5",
    max_tokens=1024,
    speed="fast",
    messages=[{"role": "user", "content": "How do I validate input in C?"}],
)
print("Served by", response.model)
```